A 400 error in response to a new `user.message`, from a Claude Managed Agents session that is still waiting on a tool call, is what follows one particular failure in the claude-quickstarts NVIDIA OpenShell sandbox demo. Recovery means correcting the underlying cause and creating a new session. That failure is a non-zero exit from `on-work.sh`, the script the host runs for each claimed work item to start a worker inside the session's sandbox.